**An earlier reload does not prove the new certificate is live**

Say you copied new certificate files to a Docker Compose host of a Claude Enterprise MCP tunnel at 14:20, while replacing the certificate authority (CA) of your supplied server certificate, and the proxy log has a reload stamped 14:05. That entry predates the copy, so it does not qualify. What shows the host has stopped serving the old certificate is a `TLS certificate reloaded` line timed after the copy in `docker compose logs --since 1h mcp-proxy`.